A finance-tools developer wants an agent to build a Costco valuation model to a written standard. He also needs an identifier and a timestamp to store in his jobs table, so later grading updates land on the right row.

Claude Managed Agents (beta, header `managed-agents-2026-04-01`) covers both needs with one event. Sending `user.define_outcome` to a session initiates an outcome: a target result that a grader scores against a rubric, a markdown list of criteria. Here the rubric was uploaded earlier through the Files API:

```json
{
  "type": "user.define_outcome",
  "description": "Build a DCF model for Costco in .xlsx",
  "rubric": { "type": "file", "file_id": "file_01..." },
  "max_iterations": 5
}
```

On receipt the event is echoed back with `processed_at` and `outcome_id` included (Java names them `processedAt` and `outcomeId`). He saves both, and matches later `span.outcome_evaluation_*` events by their `outcome_id`.